**Worked Example: A Lab Brings Scholar Gateway into Claude and Claude Code**

A cell biology lab on the Claude Team plan is planning a new round of experiments. The group wants cited literature to inform the plan and chooses Scholar Gateway by Wiley (Beta), a connector that gives Claude access to peer-reviewed Wiley research.

**The owner adds the connector.** The lab's organization owner opens Admin settings > Connectors, clicks "Browse connectors", clicks "Scholar Gateway", and clicks "Add to your team". An owner on the Enterprise plan would follow the same four steps.

**A postdoc extends it to Claude Code.** She connects Scholar Gateway in Claude first, going to Settings > Connectors, clicking "Connect" and authenticating with her Wiley account. Her Claude Code session is signed in to another Claude account, so she switches to the one that holds the connection:

```
/login
```

She then restarts Claude Code and runs:

```
/mcp
```

The claude.ai section of the list does not show Scholar Gateway at first. She selects "Show unused connectors" at the end of that section and finds it there.

**The literature review.** She asks Claude to identify articles relevant to her planned assay, to summarize and evaluate three of them individually, and then to describe what the whole set shows in aggregation. Literature review of this kind, done while planning experiments and research plans and returning cited insights, is a common use of the Scholar Gateway connector.